The flag-ramp proposal in the fictional web-shop example of Anthropic's On-Call Kit is a plan, placed at the end of Claude's diagnosis, to step a feature flag down in stages. For INC-372 it took the new-checkout-flow flag 25% → 10% → 0%, with 10-minute holds and abort-and-restore if the decline rate moved. The on-call engineer executed it by hand in four minutes. In the example's words: "Claude wrote the plan; a human ran it."